A user who wants to check account balances or positions, see real-time quotes, look at historical price bars or K-line charts, or get futures and options data can ask for all of it inside a chat with Claude. Analyst ratings, price targets and the management of watchlists are available the same way, with no need to leave the conversation. The plugin that provides this is Webull, listed in the Claude marketplace.